**Sending a document in and getting a new one back**

A workflow might hand Claude an existing Word file and expect a PowerPoint presentation in return, using Agent Skills in the Messages API. The Word file is uploaded first, and the request refers to it with a container upload block so the Skill can work on it. The presentation comes back as a `file_id`, which is then used to download the content. Both the upload and the download go through the Files API.